Claude Docs, the feature for writing living documents with Claude and collaborators, is available on the Free, Pro, Max, Ultra, Team, and Enterprise plans. It is on by default, with one exception: on Enterprise plans, it turns on by default on October 15, 2026. An Enterprise owner who wants the feature before that date can turn it on in Organization settings > Artifacts.